**Making sure a pull request can't skip a requirement**

An engineering manager wrote "every PR needs the release label and a second reviewer" in the repository's `CLAUDE.md`, the file of conventions that Claude loads with the repo. He assumes that settles it for pull requests Claude opens from Slack.

For Claude Tag (Claude in Slack), a `CLAUDE.md` is guidance, while a required status check is a gate. Written conventions steer Claude, but they don't enforce anything. If a pull request must carry a label or pass a check, that requirement should be a repository rule rather than a memory note or a skill.

Review works the same way. Requiring approval from someone other than the person who asked Claude for the change is also a matter for a repository rule. The manager keeps the label convention in `CLAUDE.md` so Claude knows it, and sets repository rules for the label and the second approval.